A freelance copywriter has finished a contract during which he signed in to Claude Desktop with the client's work account. The app still follows the client's settings, and he is thinking about uninstalling it to shake them off.

The client manages Claude Desktop 3P with the Enterprise Admin Console, where Anthropic hosts the organization's settings. When a user signs in with their work account, the app downloads the settings that apply to them and sends model requests to the organization's inference provider. A user leaves that configuration by choosing **Log out** from the account menu.

This step covers one user. An administrator who wants to move every device off the console follows a separate procedure for returning the fleet to MDM.